An intern at a city bus-arrival app has been handed an admin token and a half-finished cURL command. The command is meant to help connect the team's Google Cloud bucket to Claude, but the line that says who is calling is missing.

The request goes to the Admin API to set up customer-owned storage, the Enterprise Frontier Safeguards (EFS) beta feature that keeps a workspace's Sealed Safety Data in your own bucket. It authenticates with an access token that has the `org:admin` scope and belongs to an account with the admin role. She stores the token in `ANTHROPIC_AUTH_TOKEN` and sends it as a bearer token:

```bash
-H "authorization: Bearer $ANTHROPIC_AUTH_TOKEN"
```

The command also needs `anthropic-version: 2026-10-21` and `anthropic-beta: efs-2026-10-01`. If a 401 error comes back, she gets a new token, because these tokens are short-lived.